**The `buckets` map**

`buckets` belongs to an enabled `storage` control in the Claude API's beta Google-managed project data controls for Claude on Google Cloud's Agent Platform. It maps region codes to the configured Cloud Storage bucket and leaves out regions with no bucket. Each object has `bucket_name`, `project_number`, `kms_key_name` (the resource name of the Cloud KMS key the bucket encrypts objects under by default), `location` (as Cloud Storage reports it) and `project_id`. The last three are `null` until the region has confirmed the bucket. `kms_key_name` is also `null` when the bucket has no default key.